A mistyped `repo` or `path` in a Claude Code plugin marketplace entry stays hidden until someone installs that plugin. Running `claude plugin validate` won't expose it, because validation reads only files in the marketplace directory and installation is the first time Claude Code fetches the remote location. Consider this `source` for a plugin kept in a monorepo:

```json
{ "source": "git-subdir", "url": "your-org/monorepo", "path": "tools/my-first-plugin" }
```

This timing holds for `git-subdir`, `github` and the other remote plugin sources.